Researchers at a university lab reserve the shared microscope through an assistant that can add bookings but can't see them. It placed a new session on top of one that already existed.

The assistant needs a second tool, a function that Claude can ask the app to run. Anthropic's agent tutorial for the Claude API adds `list_calendar_events` to the `tools` array that already holds `create_calendar_event`, so that Claude can look at the schedule before it creates anything. The tool has one parameter, `date`, which is required. In Python:

```python
tools.append({
    "name": "list_calendar_events",
    "description": "List all calendar events on a given date.",
    "input_schema": {
        "type": "object",
        "properties": {"date": {"type": "string", "format": "date"}},
        "required": ["date"],
    },
})
```

In the tutorial's expected output, `claude-opus-5-6` finds a 2pm to 3pm meeting and schedules the new session for 10am to 11am. With two tools, the loop must process every `tool_use` block in a response.